# Does the Streamline Icons Plugin Cover What You Need? A Decision Guide

This guide matches common needs against the Claude marketplace listing for Streamline Icons, a plugin that inserts graphic assets such as icons.

**You want something from Lucide, Heroicons, Phosphor or Font Awesome.** All four appear by name. They are open-source sets, and the listing says the plugin inserts from them in addition to Streamline's own material.

**Your preferred open-source set is a different one.** The listing's phrase is "open-source sets like Lucide, Heroicons, Phosphor and Font Awesome". The four names are examples, so the wording neither confirms nor rules out another set.

**The job calls for more than icons.** From Streamline, the plugin also inserts illustrations, elements and emojis. A person who needs one icon, one illustration and one emoji finds all three kinds in the description.

**A particular file format matters.** PNG and SVG are the two image file formats that the listing names. If you need either one, it matches the description; no other format is mentioned there.

**You need to know who is behind it.** The plugin is made by Streamline, whose icons, illustrations, elements and emojis it inserts. On claude.com, the marketplace entry is marked "Anthropic verified".